Accenture named resilience as the technical challenge for conversational AI in its contribution to Anthropic's 2026 State of AI Agents report. It said that traditional stateless systems are optimized for scalability but lose context when disrupted. AI interactions, in Accenture's view, need to tolerate interruptions such as network glitches, user breaks and system restarts while maintaining continuity, much as human conversations naturally resume after a disruption.